You picked 1 day for a Claude Developer API key and now wish it would last a month. Extending it is not possible, so a longer lifetime means creating another key in the Claude Console. The 30 days preset would cover that month; the remaining presets are 3 hours, 1 day, and 7 days, and a custom date and time is available too. Any maximum expiration policy in your organization limits these choices. This value, locked at creation, is the key's expiration.